It works in the staging project and fails in the new production project. A city library's reading-recommendation service uses Claude Models on Google Cloud (Anthropic managed), and the fresh deployment gets a 403 on its first call.

On this platform, Google Cloud checks each request before forwarding it to Anthropic, so the fix starts on the Google Cloud side. For a 403, confirm two things:

1. `claude.googleapis.com` is enabled on the project.
2. The caller's IAM role, which defines what that identity may do, allows the request.

If the 403 reads `Permission 'UNKNOWN' denied`, check the request's path instead, because Google Cloud doesn't offer that route and no IAM role fixes it.

A 401 is a different matter. On Claude Models on Google Cloud (Anthropic managed), it can mean a problem with the Google Cloud credentials.